Task 4 (Chart Generation) of the initiating-coverage skill in Anthropic's financial-services repository draws on four inputs. The Task 1 company research document feeds 9 charts, the Task 2 financial model with all 6 tabs feeds 8, the valuation tabs that Task 3 adds to that model feed 6, and external data access feeds 2. If Task 1, 2 or 3 is incomplete, the skill tells Claude to stop immediately and inform the user which tasks need finishing first. Claude is also told not to create placeholder charts or skip charts because data is missing.